**Q: Searched the Claude Messages API request body for a parameter that sets where code execution happens. Nothing. Am I missing it?**

You're looking at the wrong level. On Claude Platform, code execution counts as endpoint processing, as does image transcoding, and the location of endpoint processing is governed by workspace geo. The same setting determines where data is stored at rest. Workspace geo belongs to the workspace and is configured in the Claude Console: you set it when creating the workspace, and it can't be changed afterward. Currently `"us"` is the only available value.

The request parameter you may have spotted, `inference_geo`, is a separate control that covers only where model inference runs. On Claude Platform on AWS and Claude Models on Google Cloud (Anthropic managed), workspace geo is not configurable.